A ceramics studio's glaze-troubleshooting tool is being tested on several Claude models side by side. In one column, the reasoning panel opens with a rich few lines and then thins out. In another, the panel stays blank for a while and then fills. The tester logs both as bugs.

Both are expected with `display: "summarized"`, where a thinking block's `thinking` field holds a summary of the reasoning. On Claude Opus 4.6, Claude Sonnet 4.6, Claude Opus 4.5, and Claude Haiku 4.5, the first few lines of the summary are more detailed than the rest.

Timing also depends on the model: a summary either streams while Claude thinks or arrives after the reasoning ends. On Claude Opus 5.6 and Claude Sonnet 5.6, each block's summary arrives after that block's reasoning ends, and no request setting changes this. The panel needs to tolerate a pause with no text.